The first eval for a language tutoring app built on Claude is small: one run per example, no train or test split, no written grader comments. Its developer is thinking of filling the report data with empty placeholders so that nothing breaks.

Placeholders are unnecessary with the hillclimb eval report renderer, which turns `state.json` (schema v2) into `report.html`. It shows the fields that are present and hides the ones that are absent. A minimal state with just `metrics`, `variants` and `examples` renders fine, so the developer can write those three arrays and stop.

The same renderer serves the app as its eval grows. A maximal state that includes reps (repeated runs), splits, judge explanations, attachments and confidence intervals gets all of those rendered too. Each can be added to `state.json` once the data exists.